Years of readings pile up in the text exports of a weather-station dashboard. When its assistant let Claude open one to repair a header row, the whole export went into the conversation, though the first stretch would have been plenty.

Claude Platform's text editor tool has an optional setting for this. `max_characters` goes in the tool definition of the Messages API request and controls truncation when large files are viewed:

```python
{
    "type": "text_editor_20250728",
    "name": "str_replace_based_edit_tool",
    "max_characters": 5000,
}
```

The `type` value matters. `max_characters` works only with `text_editor_20250728` and later versions of the tool, so the developer checks the version string first. The tool is client-side, which means the dashboard's code cuts the file contents to that length when it answers a `view` command, Claude's request to read a file.